**Is INC-2026 in Anthropic's oncall-kit repo a record of a real outage?**

No. The file `test-fixtures/corpus/threads/INC-2026.md` in the anthropics/oncall-kit GitHub repository is a made-up incident thread, and its title says so: "INC-2026 — 2026-06-12 (FICTIONAL — test fixture)".

In the invented story, alerts-bot reports at 22:45 that the `runner-capacity` alert is firing, and Priya Shah picks it up. Shah looks at `runner.available` by pool, the autoscaler logs and the read-only command `kubectl get nodes | grep NotReady`, then checks node image and driver versions against the last known good. The root cause is "autoscaler stuck again (cloud API errors)", and the fix is "restart; added retry." At +24m, metrics are back to baseline and Shah resolves the incident.